**Q: This customer applied to Anthropic for EFS themselves, and we marked them eligible too. Does taking off our mark cancel both?**

It removes only your mark. If Anthropic approved the customer's own application for Enterprise Frontier Safeguards (EFS), that approval continues after your platform removes its eligibility mark from the user profile.

You can see the effect when you retrieve the profile through the Claude API: `programs.efs` (`Programs.Efs` in C# and Go) can keep its value, or clear and later regain it.

For such a customer, moving their traffic is what ends EFS through your platform. Send their requests through the workspace without EFS and keep including their user profile ID.